**A coding agent that checks its designs first**

A team building a food-delivery backend wants Claude Sonnet 5 to write features, with another model weighing in before major design choices. They would rather not wire up that second call themselves.

In Claude Managed Agents (beta; advisor models aren't available on Amazon Bedrock), an advisor is a model the session's primary thread can consult mid-turn. The Python SDK sets it when the agent is created:

```python
agent = client.beta.agents.create(
    name="Backend engineer",
    model="claude-sonnet-5",
    system="You implement backend features end to end. Consult the advisor before major backend design decisions.",
    multiagent={
        "type": "multiagent_20261001",
        "advisor": {"type": "enabled", "model": "claude-opus-5-6"},
    },
)
print(agent.id)
```

The top-level `model` does the implementation, and the `model` inside `advisor` gives the guidance. The system prompt says when to consult. Delegation and workflow runs also stay enabled here, since those two settings are left at their defaults.